**Q: I've been assuming Claude's reasoning is free space, outside the context window. Is that right for long Messages API conversations?**

That assumption is wrong. Thinking, the reasoning Claude does before an answer, counts against the context window. It comes back as thinking blocks, and earlier blocks that stay in the conversation count as input on later requests.

Which earlier thinking blocks are kept depends on the Claude model, so a context estimate made for one model may not carry over to another. Check the behavior of the model you use. When earlier reasoning takes up too much room, a feature called thinking block clearing frees that space.